`pi_knowledgebase_query` is the knowledge base tool in the Pi Security plugin for Claude. It is listed on the Claude marketplace along with two playbook tools, a report upload tool and `whoami`:

```
pi_knowledgebase_query
pi_playbook_comment_create
pi_playbook_task_query
pi_report_markdown_upload
whoami
```

Of these five, `whoami` stands out as the only tool name in the whole plugin without the `pi_` prefix.